Captions sometimes change after they have been approved, and such an edit may never have passed through review. To keep that text out of the schedule, only the approved caption may be staged for a social post, and a later version that bypassed Checkpoint 3 may not. Checkpoint 3 is a step in the social-content-engine skill of Anthropic's Small Business plugin, which gives Claude this requirement among its pre-staging checks.